**Q: I've shipped OAuth integrations before, though never a Zoom App. What's the least I have to add under Scopes?**

Add `zoomapp:inmeeting`. The Debugging Guide in the Zoom plugin for Claude, which sits in the `zoom-apps-sdk` skill of Anthropic's knowledge-work-plugins repository, marks that scope as the minimum required for a Zoom App. To set it, open Zoom Marketplace at marketplace.zoom.us, select your app and go to the Scopes tab. The guide includes this step in its Marketplace configuration for local development, alongside the Feature tab settings for the Home URL, the OAuth redirect URL and the Domain Allow List.